**Need the exact model IDs that accept server-side fallback, for a config allowlist.**

Ten models support server-side fallback, the Claude Platform beta that retries a refused request on another model within one API call. Grouped by family, they are:

- Fable: `claude-fable-5-2`, `claude-fable-5-1`, `claude-fable-5`
- Mythos: `claude-mythos-5-2`, `claude-mythos-5-1`
- Opus: `claude-opus-5-6`, `claude-opus-5-5`, `claude-opus-5`
- Sonnet: `claude-sonnet-5-6`, `claude-sonnet-5-5`

Copy the IDs individually instead of generating them from a version pattern, because the families don't list the same versions: Fable and Opus have three entries each, while Mythos and Sonnet have two. Requests use the beta header `server-side-fallback-2026-07-01`, and the feature is in beta on the Claude API and on Claude Models on Google Cloud (Anthropic managed).